**Q: I'm new to this and haven't set up a certificate yet. Since MCP webhook deliveries are signed anyway, can I register an `http://` callback URL?**

You can't. The MCP Events extension (SEP-3415, created 2026-10-05, Final) says callback URLs MUST use `https://`. When a client calls `events/subscribe`, the method that registers a webhook, with a non-`https` value in `delivery.url`, the server MUST reject the request with `InvalidParams`.

The stated reason is confidentiality: event payloads, and the `delivery.secret` sent in the subscribe request, would otherwise transit in cleartext. You can put an intermediary in front of your receiver, because intermediaries MAY terminate TLS. Signature verification does not depend on end-to-end TLS, since the HMAC covers the raw body and the timestamp.